**I'm new to this. I turned on streaming in my Claude API request, but a huge tool argument prints nothing until the very end. Did I forget a required field?**

Nothing required is missing. You are seeing standard buffered streaming, which a tool gets when the optional `eager_input_streaming` field is left out. In that mode, the Claude API holds each parameter value, validates it, and only then streams it back. A large parameter therefore produces no output until Claude has finished generating all of it.

One exception exists: a request carrying the `fine-grained-tool-streaming-2025-05-14` beta header gets fine-grained (unbuffered) streaming for tools that omit the field. To see fragments early, set `eager_input_streaming` to `true` on your user-defined tool.